**Q: My agent on the Claude API writes little plans and notes between its tool calls, and honestly no user ever sees them. Is there any downside to just prompting it to stay quiet?**

There can be. A system prompt instruction against narrating between tool calls is worth testing for latency in your situation, since nobody reads that text and the model writes output tokens one at a time. The risk is accuracy: commentary can help keep the model on track on long-horizon tasks, so removing it may hurt there. Check accuracy on each model you would run the agent with. Speed gains aren't guaranteed either. In the Claude Cookbook's latency eval (November 2, 2026), the instruction changed neither p50 nor p90 latency significantly for Opus 5.5 at medium effort.